To run models like Claude directly on client data while staying inside the existing governance framework, the marketing agency Power Digital uses Snowflake Cortex AI. The data sits in secure environments that the agency sets up quickly for each client on Snowflake. Anthropic reported this arrangement in a September 23, 2026 article on Claude Marketplace customers.